Ingrid assembled a Model Context Protocol (MCP) server for her newsroom from snippets found online, and she suspects old and new code are mixed together. Most published examples show v1 code, according to the mcp-builder skill's Node/TypeScript SDK v2 guide in anthropics/skills, so the worry is reasonable.

That guide's quality checklist tells her what to look for. The `package.json` of a v2 server should depend on `@modelcontextprotocol/server`, not `@modelcontextprotocol/sdk`, and on `zod` at `^4.2.0` or later. The code should contain no imports from `@modelcontextprotocol/sdk/...` and none from `zod/v3`. The v2 imports look like this:

```typescript
import { McpServer } from "@modelcontextprotocol/server";
import { serveStdio } from "@modelcontextprotocol/server/stdio";
import * as z from "zod/v4";
```

Ingrid checks the two dependencies first, then searches her files for the two disallowed import paths.